**Which Claude credits expire each billing cycle and can't be refunded?**

Some credits on a Claude account lapse when each billing cycle closes and are never eligible for a refund. These are the monthly API credits bundled with the Max, Ultra, and Team plans. No refund is possible because the subscriber didn't buy them; they were included as part of the plan. Anyone who wants value from them has to use them within the cycle.